Starting a Zoom meeting as host from an iOS app calls for credentials from the backend before the app acts. The backend supplies a role-aware signature and the host `ZAK`, and only then does the app invoke the start path with the host token. The Zoom plugin in the anthropics/knowledge-work-plugins repository lays out this sequence as the host half of its iOS Join/Start Pattern example for the Meeting SDK.